**`managed-agents-2026-04-01` and the `multiagent` config**

`managed-agents-2026-04-01` is the beta identifier that the Claude Cookbook multiagent recipe (May 3, 2026) uses for Claude Managed Agents. The `multiagent` config, which defines a coordinator agent's team, belongs to that beta, and so do its event types, such as `thread_created` and `thread_message_received`. The recipe's Python code stores the identifier in a list and supplies it whenever an agent is created:

```python
BETAS = ["managed-agents-2026-04-01"]

a = client.beta.agents.create(
    name=name,
    description=description,
    model=MODEL,
    system=system,
    tools=tools,
    betas=BETAS,
)
```